# First-day checklist for a new operator of self-hosted Claude Managed Agents

**1. Get access.** Self-hosted Claude Managed Agents is available on request, and the request goes to your Anthropic account team. When your Claude Console organization was already granted access, sign in to the Claude Console and switch to that organization.

**2. Learn the opening move for any problem.** Confirm that the deployment runs the latest release before you investigate anything else. Skip this check only when an upgrade or a rollback is partway done.

**3. Know which log answers which question.** Before the servers start, a migration changes the database schema, and the migration log records that step. Everything after it goes to the server log.

**4. Practice printing both logs.** On Docker Compose, change to the Compose directory, which is the one that holds `docker-compose.yml`, and run one command:

```bash
docker compose logs migrate cma-server
```

Kubernetes needs the name of the server's Deployment first:

```bash
server=$(kubectl -n cma-server get deployment -l anthropic.com/role=server -o jsonpath='{.items[*].metadata.name}')
echo "$server"
```

A blank result is a reason to check whether `kubectl` points to the right cluster. With a name on the screen, stay in that terminal and run:

```bash
kubectl -n cma-server logs job/$server-migrate
kubectl -n cma-server logs -l anthropic.com/role=server --prefix --tail=20
```

The first line prints the migration log. The second prints the end of each server's log. Swap `--tail=20` for `--tail=-1` when you want to search the server log in full.